**Where a whole personal setup goes**

Tomasz, a data engineer on the team, has spent months tuning how he uses Claude Code and wants to add his arrangement to the shared GitHub repository anthropics/claude-code-playground. He is unsure where the files belong and how complete they need to be.

His entry goes under `claude-code/workflows/`, the directory for end-to-end personal setups. It is organized as one folder per person or workflow:

```
workflows/<name>/
```

Two expectations apply to the folder. It follows the repository's `_template/README.md`, as every entry does. It should also be runnable, or at least reproducible, from the folder alone. For Tomasz, that means whatever a reader needs to run his setup, or to rebuild it, belongs inside his own folder. If someone would have to hunt elsewhere for a missing piece, the entry falls short of that expectation.